The IP portfolio deadline report, produced by `/ip-legal:portfolio --report` in the ip-legal plugin of Anthropic's claude-for-legal repository, sorts assets into five groups, where N is the number of days in the reporting window:

- 🔴 lapsed / in grace
- ⏰ due within N days
- 🟡 upcoming (beyond 30 days, within N days)
- 🌐 agent-managed
- ❓ unknown

A summary follows the groups and gives the total assets tracked, the number of deadlines in the window and the date of the last audit.